Two changes in Claude Code 2.1.285 affect whether the WebFetch tool is available. When the organization policy fails to load at startup, Claude Code holds WebFetch back until the policy arrives; this applies to Team sessions, Enterprise sessions, and any session whose sign-in plan it is unable to determine. For anyone who wants WebFetch switched off, the release introduced an environment variable named `CLAUDE_CODE_DISABLE_WEB_FETCH`.